Showing Claude Fable 5 how many tokens it has left can have a side effect during very long sessions. The model may now and then cut its work short, propose a summary and handoff, or recommend starting over in a new session. Keeping those numbers out of the model's view is the preferred fix. Where the agent harness has to display them, a line such as "You have ample context remaining. Do not stop, summarize, or suggest a new session on account of context limits. Continue the work." helps. These are the rare cases of context-budget concern.